Priya runs the reporting team at a furniture retailer. Her team packaged its house style for quarterly summaries as a skill of its own, yet she still pastes the same instructions into every new agent she creates through the Claude API.

With Managed Agents, she can attach the skill when she creates the agent. The Create Agent endpoint (`POST /v1/agents`) takes a `skills` array, and a user-created skill goes in with `type: "custom"`. Its `skill_id` holds the skill's tagged ID, a string of 1 to 64 characters that looks like "skill_01XJ5...". An optional `version` field accepts a string or null.

```json
{
  "skills": [
    {"type": "custom", "skill_id": "skill_01XJ5..."}
  ]
}
```

The ID above is shortened, so Priya substitutes her skill's full tagged ID. The endpoint is in beta, and her request must send `managed-agents-2026-04-01` in the `anthropic-beta` header.